**Q: I just uploaded a plugin and never chose an install setting, yet the response already has an `organization_installation_preference`. Where did that come from, and does it apply to everyone?**

It came from the plugin marketplace's default. In the Claude Plugins API (Claude Enterprise organizations), `organization_installation_preference_inherited` is true while an organization-owned Plugin has no organization-wide setting of its own and uses that default.

`organization_installation_preference` is one of `required`, `auto_install`, `available`, or `not_available`; a value the API does not yet name is returned as stored. Every member gets this setting unless an RBAC Group they belong to holds its own. For member-owned Plugins, both fields are null, because those Plugins have shares instead.